**Users without the Artifacts capability on Enterprise plans**

Lacking the Artifacts capability on a Claude Enterprise plan means a user can't create, edit, publish, or share artifacts. Such users can still open artifacts shared with them, comment, and change their data at the sharing level they were given, up to Contributor, which allows use without editing the artifact itself. Someone shared as an Editor gets Contributor access at most. "New artifact" may be grayed out with the tooltip "Contact your admin to request access to this feature."